**Q: A teammate's Google Cloud script has the workspace ID inside the URL. I'm writing the AWS version of our "update agent" call, so I should add `/workspaces/...` to that URL too, right?**

No. On Claude Platform on AWS, the Update Agent request names the workspace in a header:

```bash
-H "anthropic-workspace-id: $ANTHROPIC_AWS_WORKSPACE_ID"
```

The URL stays short and has no workspace segment: `https://aws-external-anthropic.$AWS_REGION.api.aws/v1/agents/$AGENT_ID`. Your teammate's script looks different because the Google Cloud (Anthropic managed) form of the call puts the workspace ID in the path and sends no `anthropic-workspace-id` header. Update Agent belongs to the Claude Managed Agents beta, so your AWS request also carries `anthropic-beta: managed-agents-2026-04-01` next to the workspace header.